A QA lead is tired of rewriting brittle test scripts before every release. She wants to describe a check in ordinary words and have software click through the product to confirm it works, and she wonders whether such a tool can handle volume.

Momentic builds this kind of product. Its customers describe their tests in plain English, and Momentic runs through the interface to verify everything works before a release ships.

In Anthropic's announcement that Claude was generally available in Microsoft Foundry, Momentic said: "We found Claude Opus especially suited to this, and running it on Azure Foundry we now serve millions of tokens per minute with the reliability our customers depend on." Both the judgment about Claude Opus and the throughput figure are Momentic's own. Claude Opus 4.8 was among the models available in Foundry at general availability.